"How long will this take, and how many people do we need?" a chief financial officer asks after seeing a multi-year estimate for moving the company off its old systems. One alternative appears in the Claude Marketplace listing for Tessera AI, a product powered by Claude. According to the listing, Tessera's AI agents work in two stages. First they map the code, configuration and data across a company's whole estate of systems. Then they plan and execute the migration work, which Tessera says usually takes large teams years. Tessera claims the result is shorter modernization timelines for IT leaders, with less risk to core operations. Since those gains are the vendor's own claims, the CFO asks the IT team to weigh them against the existing plan.